A fantasy football app feeds the same block of season statistics into every question that a user asks. After the team moved from Claude Sonnet 5 to Claude Sonnet 5.6, the bill for those repeated tokens halved, although both models list $2 per million base input tokens.

Prompt caching on Claude Platform prices cache reads (tokens served from a stored prompt prefix) by model, so no single rate covers every model:

- 0.025 times base input: Claude Fable 5.2, Mythos 5.2, Fable 5.1 and Mythos 5.1.
- 0.05 times base input: Claude Opus 5.6, Opus 5.5, Sonnet 5.6 and Sonnet 5.5.
- 0.1 times base input, the standard multiplier: all other models.

Claude Sonnet 5 therefore reads at $0.20 per million tokens and Claude Sonnet 5.6 at $0.10. A cost forecast for the app needs the multiplier of the specific model that it calls.